Amara is adding a trusted token source to her company's OAuth 2.0 server so that Claude can call an HR scheduling API from Slack. The form asks who signs the incoming tokens, and she has typed `https://identity.anthropic.com`, thinking the domain is enough.

For a Claude Tag authorization server connection, where Claude presents an identity token and receives one of her access tokens, the issuer includes a path and must be matched exactly:

```text
https://identity.anthropic.com/agents
```

If her server can configure itself through OpenID Connect (OIDC) discovery, the discovery document is here:

```text
https://identity.anthropic.com/agents/.well-known/openid-configuration
```

The same issuer appears in the **Issuer** row of the console's **Set your authorization server to accept these values** card, where she can copy it. Matching the issuer isn't sufficient by itself, because every organization's tokens share it. Her server must also confirm that each token's subject belongs to her organization.